`BetaManagedAgentsMultiagentSubagentsEnabledParams` is the variant of the Claude Managed Agents subagents setting under which an agent can spawn session threads. Every thread spawned this way runs one of two kinds of agent. A predefined agent is a saved agent that is listed in `predefined_agents`. An inline agent is one that the spawning agent defines at the moment it spawns the thread, and that inline agent is not saved.